Tool call placement follows a single rule on all cloud platforms that offer self-hosted sandboxes for Claude Managed Agents (beta). Tool calls must run somewhere with no path to the worker's cloud credentials and no path to the cloud metadata server. Those credentials are what the worker authenticates with on a cloud platform, in place of the environment service key. Tools have whatever permissions your process has, and Anthropic's security boundary stops at the sandbox, so arranging this separation is your job.